**What `find_available_rooms` returns and leaves out**

`find_available_rooms`, a tool on an example room booking MCP server, returns only the room details Claude needs. Asked for a room for six people at 10 a.m., it responds with:

```json
{"available_rooms": [{"id": 3, "name": "Room 215", "seats": 12}]}
```

The underlying `GET /rooms` endpoint also supplies each room's floor and cost center, and the tool drops both. All output from an MCP tool enters Claude's context, where fields Claude has no use for just occupy space.